**Q: Is it right that Assembled used two different Claude models, one for hard reasoning and one for speed?**

Yes. At the time of Anthropic's case study, the support operations platform Assembled was developing features to help companies deploy the right resource at the right time. For that work it used Claude 3.5 Sonnet for complex reasoning tasks and Claude 3 Haiku for high-speed operations. The case study also explains how the platform assigns work: it analyzes the skills that different types of issues require and automatically routes each case to the optimal handler, which can be an AI agent or a human with specific expertise.